**Q: I'm new to Anthropic's financial-services repo. When Claude builds a three-statement model, where do the formulas come from, and can I override them?**

They come from a reference file named `formulas.md`. It belongs to the 3-statement-model skill of the model-builder agent plugin in the anthropics/financial-services GitHub repository, at this path:

```
plugins/agent-plugins/model-builder/skills/3-statement-model/references/formulas.md
```

The file opens with an instruction marked IMPORTANT: "Use the formulas outlined in this reference document unless otherwise specified by the user." Its formulas are therefore defaults, and a user who specifies a different formula overrides them. The file covers statement linkages, margins, credit metrics, forecasts, and schedules for working capital, depreciation, debt, retained earnings and net operating losses.